**Troubleshooting entry: cannot log in to Claude**

**Symptom.** An attempt to log in to a Claude account fails with a generic message such as "There was an error logging you in."

**Local fixes to try first.**

- Confirm that you are not using a VPN while accessing Claude.
- Turn off any browser extensions that are currently active.
- Clear your browser's cache and cookies.

**If the error remains.** Check Claude's status page, status.claude.com, for active incidents.

**What the status page tells you.** It lists confirmed service incidents. A service incident is a real technical problem with Claude's systems, in which Claude is unavailable or significantly degraded for all or most users. For each active incident, the page gives real-time updates on its scope, its impact, and the progress toward resolution.

**What the status page leaves out.** Capacity constraints, which are periods of high demand across all users, are not posted there. They count as normal load management, not as technical problems, and they usually ease as demand patterns shift during the day. A capacity constraint may show up as a message while you are chatting with Claude.

**Example.** A user on a laptop sees "There was an error logging you in" while connected to a VPN, with two browser extensions running. The user disconnects the VPN, disables both extensions, clears the cache and cookies, and tries again. Should the login still fail after all three steps, the next move is to open status.claude.com and look for an active incident.